An engineer at a recipe app was connecting an Amazon S3 bucket to Claude when the test failed. He closed the browser tab, spent the afternoon getting an AWS organization policy corrected, and now wonders whether he has to begin the whole connection from scratch.

He can pick up where he stopped. The bucket is for customer-owned storage in Enterprise Frontier Safeguards (EFS), a beta feature that puts a workspace's Sealed Safety Data in the customer's own cloud account. There are two ways to rerun the test in the Claude Console after a fix:

* With the **Connect storage** dialog still open, click **Test again**.
* With the dialog closed, click **Finish setup** in **Storage destinations**, then click **Test setup**.

He takes the second route. If the test keeps failing after the fix, he should tell his Anthropic account team.